"How should I word the instruction so that it always quotes the rental terms?" asks a developer working on a car-rental help widget. She also plans to append "Answer only in JSON" so that the front end can parse replies.

With `search_result` content blocks in the Claude Messages API, the first instruction is unnecessary and the second is risky. When citations are enabled, she simply asks the question, and citations appear on the response text blocks that draw on her content:

```json
{
  "role": "user",
  "content": [
    {
      "type": "search_result",
      "source": "kb://fuel-policy",
      "title": "Fuel Policy",
      "content": [{"type": "text", "text": "Return the car with a full tank."}],
      "citations": {"enabled": true}
    },
    {"type": "text", "text": "Do I need to refuel before drop-off?"}
  ]
}
```

If the prompt asks for only JSON, the response might contain few or no citations. A plain question avoids that problem.